**A teammate stuck in plan mode after submitting a plan**

A teammate in a Claude Code agent team can stay in plan mode because the lead never saw its plan. This happens when Claude Code can't write the submission to the lead's mailbox file, and it lasts until the teammate resubmits successfully. The failure has its own error text, which names the undelivered message as the plan approval request: `Failed to write the plan approval request to the lead's inbox — plan not submitted; try again`.